Hive inspection notes in a beekeeping cooperative's app can now be tidied by Claude, and the happy path works. Release is blocked by a checklist item that says only "harden the file editing", and the developer needs to turn it into real tasks.

The app uses Claude's text editor tool, `str_replace_based_edit_tool`, through the Messages API. The tool has access to the local filesystem, and a complete implementation includes a security step with four measures:

- Validate file paths, so that directory traversal (a path that leads outside the intended folder) is prevented.
- Create a backup before making a change.
- Handle errors gracefully, for example by returning a `tool_result` with `"content": "Error: File not found"` and `"is_error": true`.
- Implement permissions checks on the files being created, read or modified.

All four live in the cooperative's own code, because the tool is client-side and runs in the developer's environment.